MultiVI and veloVI differ from the other scvi-tools 1.x setup calls shown in the Bio-Research plugin's environment reference. MultiVI uses MuData, so it calls `setup_mudata` on a MuData object `mdata` and names an RNA layer and an ATAC layer. veloVI is found in `scvi.external` instead of `scvi.model`, and its `setup_anndata` call names spliced and unspliced layers of `adata`.

```python
# MultiVI (uses MuData)
scvi.model.MULTIVI.setup_mudata(mdata, rna_layer="counts", atac_layer="counts")

# veloVI
scvi.external.VELOVI.setup_anndata(adata, spliced_layer="spliced", unspliced_layer="unspliced")
```